The slack-gif-creator skill in Anthropic's anthropics/skills GitHub repository, which helps create animated GIFs optimized for Slack, depends on three Python packages: `pillow`, `imageio` and `numpy`. Its instructions give a single pip command, under the heading Dependencies, that installs all three at once.

```bash
pip install pillow imageio numpy
```